**Zero hits from my search tool: throw an exception?**

*My custom tool for the Claude API normally returns `search_result` blocks. When the index is down or nothing matches, I raise an error, and that seemed like the honest thing to do. Is there a better pattern?*

Return a plain text block describing the outcome instead of raising. For an empty search, the tool result's content can be:

```json
{"type": "text", "text": "No results found."}
```

A failed search gets the same treatment, with wording that says what happened. Claude then explains the empty result to the user, and the conversation carries on. This doesn't conflict with the rule against mixing block types in a tool result, because that rule applies only when at least one `search_result` is present, and here there is none.